**With Code Mode on, does Claude Code's auto mode classifier still inspect every tool call?**

No. With Code Mode on in auto mode, the code that Claude writes goes to the classifier (the model that reviews actions instead of you) once, before it runs. The tool calls inside that code don't go to the classifier individually.

Your permission rules still give you control over those calls: a `deny` rule blocks a call, and an `ask` rule requires a prompt. Be careful about treating them as complete coverage for shell commands, though, because Claude can run Bash commands in forms the rules don't match.